**`Disk full:`, `Disk quota used up:`, and `Nearly out of inodes:`**

In Claude Code, a result line that starts with one of these three prefixes follows a command that did run and exited with a nonzero code. The line names Claude Code's temporary directory, where command output is saved, so you know which volume to free. A `Disk full:` message can report that whatever the command printed was lost and that the command's own writes may have failed with "No space left on device". Versions before v2.1.309 worded these messages differently.